A running-club scheduling site is adding a Claude sign-in button to its login page. The OAuth app behind the live server shows **Test users only** for **Who can link** on its **Settings** tab in the Claude Console. If the developer ships the button as is, every visitor sees a button that fails for them.

This matters when testing sign-up from your connector, the beta feature in which Claude offers **Continue with Claude** to people adding a connector. With **Test users only** set, three things come before the deploy:

1. Add the testing Claude account's email address to the **Test users** list.
2. Display the sign-in button to test users alone, for example by checking a cookie.
3. Confirm that the login page recognizes the browser as a tester's.

With a cookie check, the third item means the tester's browser has to carry that cookie.